Legacy ZDR and EFS ZDR, two forms of zero data retention, do not cover the newer web fetch versions on Claude Platform in their default configuration. The cause is dynamic filtering, in which Claude runs code over fetched content and keeps only what is relevant before it enters the context window. Although the web fetch tool overall is ZDR eligible (restrictions apply to Covered Models), this default exception applies to `web_fetch_20260209` and every later version.